**Q: So at Anthropic, Claude has basically taken over from the legal team?**

No. Anthropic's Enterprise AI Transformation Guide describes Claude as a preliminary legal assistant for employees, used so that not every question has to be routed through legal teams. Employees use it to review terms of service, understand contract changes and draft compliance responses, and those drafts are for internal review. Anthropic says routine inquiries get immediate attention through AI assistance, which significantly reduces ticket volume to legal departments. The legal teams remain in place and are able to focus on complex negotiations.